**Why are there two sets of instructions for a major Anthropic SDK upgrade?**

*Curious more than stuck. I use the claude-api skill, which bundles its own upgrade steps, and I also noticed a guide on GitHub. It seems redundant to me.*

They play different roles. The guide in the SDK's GitHub repository is the authoritative change list for upgrading the SDK package across a major version. For the Python SDK going from 0.x to 1.x, that guide is `https://github.com/anthropics/anthropic-sdk-python/blob/main/MIGRATION.md`.

The claude-api skill bundles `{lang}/claude-api/sdk-upgrade.md`, where `{lang}` stands for the SDK language. That one is the executable form of the upgrade guidance.

The ranking matters when they conflict: the repository guide wins. If a bundled step contradicts what the repository says, follow the repository.